Cutting cost by moving an agent's session to a less expensive model for one step has a side effect on the Claude API: a mid-session model switch invalidates the prompt cache. To get the cheaper model for that step while the main agent loop keeps a single model, delegate the step. The delegate is a subagent spawned with the cheaper model, and on Managed Agents it takes the form of an entry in the `multiagent` roster.